"If I switch this off, do my templates vanish?" A paralegal at a small litigation firm asks this before turning off a community drafting skill whose templates he edited by hand.

They stay. In legal-builder-hub, the plugin in Anthropic's claude-for-legal repository that finds and installs community legal skills, the `/disable` command works by renaming a file. The skill's `SKILL.md` becomes `SKILL.md.disabled`:

```
SKILL.md  ->  SKILL.md.disabled
```

Under the new name, Claude no longer discovers the skill as an active one, which is what turns it off. The skill's files, references, templates and config all remain in place. The paralegal can run `/disable` with the skill's name, and his edited templates will be where he left them, even though Claude stops treating the skill as available.